**We run Claude Code through Amazon Bedrock. Will auto mode get turned on for us by default?**

It won't. Anthropic's changelog says Claude Code's auto mode stays opt-in on Amazon Bedrock, meaning it runs only when you choose to enable it. The full list of places where auto mode remains opt-in is:

- Claude Enterprise
- the Claude API
- Claude Platform on AWS
- Amazon Bedrock
- Google Cloud
- Microsoft Foundry

The new default that starts August 14 covers new Claude Code sessions on Pro, Max, and Team plans. A team reaching Claude Code through Bedrock or another listed platform keeps auto mode as an opt-in choice after that date.